`document_ids` is the single key in the JSON that the re-ranking prompt asks Claude to return, in the Claude Academy course on Claude with Google Cloud's Vertex AI. Re-ranking means having Claude reorder search results. The prompt specifies this response format:

```json
{
"document_ids": str[] # List document ids, {k} elements long, sorted in order of decreasing relevance
}
```

The value is a list of id strings. Its length is k, the number of documents to select, and the most relevant document's id comes first.